When HubSpot leads tie, the lead-triage skill in Anthropic's small-business plugin separates them with a few questions. Does this person hold authority? The skill checks `jobtitle` and `hs_buying_role`. Is there already pipeline attached? A lead that has it ranks above one that lacks it, and the answer comes from `num_associated_deals`. Is the lead still untouched by anyone? That state appears as a value of `true` in `hs_is_unworked`.